A tool that writes registry values can expand `%LOCALAPPDATA%` when it should store the variable literally. For SSH remote sessions in Claude Desktop 4.4212.0 or later on Windows, that matters when an administrator names an OpenSSH client installed under each user's `AppData\Local` folder, because machine policy must contain the path with the variable unexpanded. The symptom is a client path inside a different account's folder, for instance `C:\Windows\System32\config\systemprofile`. Seeing such a folder shows that the tool expanded the variable while writing the `sshClientPath` setting.